Legal Data Hunter, a Claude marketplace plugin for legal documents, says that it ingests its material directly from official registries. The registries it names are Légifrance, EUR-Lex, BOE, RIS, the Bundesgerichtshof and the European Court of Human Rights, and it states that there are 180+ more beyond those six.